**Is there a time limit for deleting or renaming a Claude chat? I assumed I'd have to do it right after the conversation ended.**

No such window exists. On Anthropic's consumer products, such as Claude Free and Claude Pro, you can delete or rename your conversations with Claude at any time, so an old chat can be retitled or removed just like one you started today. Both actions are available on the web version of Claude (claude.ai), in Claude for iOS and in Claude for Android. The steps differ a little by platform, but each one offers "Rename" and "Delete" options. This answer covers the consumer products only. Commercial products such as Claude for Work and the Claude API are covered separately.